**Q: After San Francisco, Anthropic planned 2026 Code w/ Claude events in London and Tokyo, right? Were those going to be streamed?**

Right. In its May 12, 2026 recap of the San Francisco conference, Anthropic said it would take Code w/ Claude, its annual developer conference, to two more cities. London was scheduled for May 20-21 and Tokyo for June 5-6. The streaming commitment covered the first day: Anthropic said that all Day 1 keynotes and breakout sessions would be streamed live. Both events were still ahead when Anthropic published those dates.